**Q: We won't get to replacing our "This is a beta tunnel" MCP tunnel for a few months. Can I leave it alone until then?**

It keeps working, provided its certificate renewal does. The server certificate of a Claude Enterprise tunnel with this banner expires after 90 days, so check that renewal is running, whether the install uses Helm or Docker Compose. Renewal has to continue until the tunnel is replaced. On Docker Compose, you remove the renewal job from the host's schedule only when you stop the old install.

While you wait, leave the old install's chart unchanged, because with Argo CD or `helm template` nothing stops chart 3 from replacing it. If a token or key leaks, follow the response procedure for a research preview tunnel.